**Finding out what Claude can do in the browser**

Hana, an engineering manager, is writing an onboarding note about using Claude Code with Chrome. She has been guessing at its browser abilities by trying requests one at a time and noting which tool names scroll past, such as `browser_batch`.

Claude Code can show her the list directly. Its browser tools come from an MCP server named `claude-in-chrome`, which appears in the `/mcp` menu. Hana starts a session with the browser connected:

```bash
claude --chrome
```

Then she follows three steps:

1. Run `/mcp`.
2. Select `claude-in-chrome`.
3. Select **View tools**.

The `/chrome` command serves a different purpose: it checks the connection status, manages permissions, reconnects the extension, and chooses which connected browser to use. The Chrome integration needs the Claude in Chrome extension 1.0.36 or later and a direct Anthropic plan (Pro, Max, Ultra, Team, or Enterprise).